**Is there a list of searches in Claude Enterprise that expose the query text in a URL? We use CMEK.**

Two kinds are named as examples, so treat them as a starting point and not a complete list. The first is any search box that looks up items such as projects, artifacts, or members by name, on the web and in the apps. The second is chat search in Claude for iOS earlier than 1.260916 and in Claude for Android earlier than 1.261123.

Both send the typed terms in the request URL. In a Claude Enterprise organization with a customer-managed encryption key (CMEK), those terms might be recorded in logs that sit outside your key.